The MCP Infrastructure Working Group automates routine administration for the Model Context Protocol project, and one of its success criteria is about the effort a request costs. Routine requests should take less time and require fewer manual steps. The group measures both quantities, time and manual steps, before automation and again after it, so the criterion rests on a comparison of measurements.